One round of tool results may not finish a task, because Claude can answer those results by asking for more tools. A manual tool-calling flow on the beta API of the Anthropic Java SDK therefore uses a `while` loop that calls `create` again on every iteration. The loop ends when `response.stopReason()` is empty or holds something other than `BetaStopReason.TOOL_USE`. Below, `createParamsBuilder` is the beta request builder and `client` is an `AnthropicClient`.

```java
BetaMessage response = client.beta().messages().create(createParamsBuilder.build());

while (response.stopReason().map(BetaStopReason.TOOL_USE::equals).orElse(false)) {
    // Execute the requested tools and append to the conversation here.
    response = client.beta().messages().create(createParamsBuilder.build());
}
```